A finding backed by several sources deserves more confidence than one resting on a single source, and data on what users do outweighs what they say they prefer. These two orderings, written as "Multiple sources > single source, behavioral data > stated preferences", are how the evidence strength of an opportunity is rated in synthesize-research, the research synthesis skill in Anthropic's product-management plugin.